**Safari Web Inspector for MCP Apps in the Claude iOS app**

Safari's Web Inspector, running on a connected Mac, can inspect an MCP App (an app that Claude shows with a Model Context Protocol tool call) inside the Claude iOS app. This works because the iOS app renders the MCP App in a `WKWebView`. Apple's guide to inspecting iOS covers the setup. After the device is connected, the Claude web view is listed under that device in Safari's **Develop** menu, and the console, network panel and element inspector work as they do on desktop.